**Q: I'm new to computer use, and the image resizing part confuses me. Does Anthropic's computer-use-best-practices quickstart (in claude-quickstarts) have something small to learn from?**

Try its localization demo, a minimal starter for click-style localization, meaning finding the point in an image that matches a description. It is meant to make the resize/rescale pipeline concrete, and the whole flow is about 100 lines in `dev_ui/localization_demo/server.py`.

```bash
python -m uvicorn dev_ui.localization_demo.server:app --reload --port 8001
# open http://127.0.0.1:8001
```

Upload any image and type a description of the target, such as "the blue Submit button". The page then displays the original image and the resized one side by side, each with a marker, so that you can see the two coordinate spaces.